The head of a small IT group at a county office has approval to update her old records programs but does not know where to begin, or whether advice aimed at large banks applies to her.

Anthropic's article on COBOL modernization says its approach works for COBOL systems of any size. It recommends starting with a single component or workflow that has clear boundaries and moderate complexity. The steps are to use AI to analyze and document it thoroughly, plan the modernization with the engineers, implement incrementally with testing at each step, and validate carefully. Tools like Claude Code, Anthropic's agentic coding tool, can automate much of the exploration and analysis. According to Anthropic, this first project builds organizational confidence and surfaces the adjustments that her particular systems need.